Mira builds an internal controls dashboard for a logistics company with several organizations linked under one parent. Her dashboard copies values from an administrator's configuration notes, and she suspects those notes describe what someone selected and not what actually applies.

The Compliance API on Claude Platform has an endpoint for this: `GET /v1/compliance/organizations/{org_uuid}/settings`, called Get effective organization settings. It returns the settings in force for one linked organization. "Effective" means the enforced result after four things are applied: regulatory restrictions (such as HIPAA), feature-availability rules, defaults for the organization's type, and dependencies between features. That result can differ from what an administrator configured.

Mira calls the endpoint once per linked organization, using a Compliance Access Key with the `read:compliance_org_data` scope, and shows the returned values in place of the copied notes.